# Troubleshooting: Workload Identity Federation rejects my assertion JWT

**Symptom.** `POST /v1/oauth/token` refuses the `assertion`, the JWT that your identity provider issued for Workload Identity Federation (WIF), Anthropic's mechanism for trading such a JWT for a short-lived access token. Decode the token and check these properties.

**Algorithm.** Only asymmetric RSA and ECDSA signatures are accepted: ES256, ES384, ES512, RS256, RS384, RS512, PS256, PS384 and PS512. A token signed with `HS256`, `HS384` or `HS512`, or one that declares `none`, is rejected.

**Key ID.** The header needs a `kid`, and that value has to match a key in the issuer's JSON Web Key Set (JWKS). A missing `kid` causes rejection.

**Size.** The limit for the assertion is 16 KiB.

**Required claims.** The payload has to include `sub`, `iat` and `exp`. The `iat` time cannot lie in the future, and `exp` has to lie in the future. Anthropic allows 30 seconds of clock skew on `exp`, `nbf` and `iat`.

**Lifetime.** Subtract `iat` from `exp`. The result cannot be greater than the issuer's configured maximum, which starts at 1 hour and can be changed for each issuer in the Claude Console.

**Issuer string.** The `iss` claim has to equal the registered `issuer_url` exactly, including scheme and trailing slashes, or the exchange returns `401 authentication_error`. An internal hostname or non-standard port in `issuer_url` is not itself a fault in the `explicit_url` and `inline` JWKS modes, or in `discovery` mode with `jwks.discovery_base` set. In those configurations Anthropic never fetches `issuer_url` and only compares it with `iss` as a string. The URL constraints cover only addresses that Anthropic connects to.